**Our Bedrock account has `global.` profiles enabled, but we're in a US region and Claude Code keeps picking `us.`. How do I point it at global?**

Set `ANTHROPIC_BEDROCK_REGION_PREFIX` to `global`. This is the case it suits: `global.` inference profiles are enabled, but Claude Code would derive a geography-specific prefix from your AWS region.

Bash or Zsh:

```bash
export ANTHROPIC_BEDROCK_REGION_PREFIX=global
```

PowerShell:

```powershell
$env:ANTHROPIC_BEDROCK_REGION_PREFIX = "global"
```

In a `us-*` region, the primary model then resolves to `global.anthropic.claude-opus-5-6` instead of `us.anthropic.claude-opus-5-6`. The prefix remains a preference, not a guarantee, and AWS GovCloud regions ignore the variable because Claude Code always uses `us-gov.` there.